**Looking at an old Claude Tag rule event with no credential field. I traced it to an ID once, but that ID may be stale. How do I get the newer one?**

It takes two lookups in the Activity Feed.

1. Find the `ccr_agent_proxy_rule_created` event with the same `rule_id` and read its `injected_credential_id`. This works only if the feed recorded that event. An unset field means the rule is a domain entry.
2. Search for a later `ccr_agent_proxy_credential_rotated` event that has this ID in `previous_credential_id`. If one exists, its `credential_id` is the Bundle credential's new `id`.

The rotated event is recorded when a secret is replaced outside the Claude Tag API, which is a beta for Claude Enterprise organizations.